**Q: We close our books on the first of the month. Last month's numbers in the Claude Enterprise cost report are final by then, aren't they?**

They are not final yet. Data behind `GET /v1/organizations/analytics/cost_report` is typically refreshed every 4 hours, and values can be revised as late events arrive and reconciliation runs. Revisions can continue until about 7 days after the end of the calendar month the usage falls in. Values for October 1, for example, can change until about November 7, so October figures pulled on November 1 may still move. Pull them again after that window if you need settled numbers.

This legacy report requires a Claude Enterprise plan and the `read:analytics` scope. New integrations should use `GET /v1/organizations/analytics/cost`.